**Is there an Anthropic cookbook on turning a pile of plain text into a knowledge graph with Claude? Where would I look?**

There is. Anthropic's claude-cookbooks repository on GitHub includes a guide titled Knowledge Graph Construction with Claude, which lives in the `capabilities/knowledge_graph` directory. Its subject is how to build knowledge graphs from unstructured text, with Claude doing the construction work. The parent `capabilities` directory is a collection of guides that each explore one capability of Claude in depth, such as classification or retrieval-augmented generation. Once you are in `capabilities/knowledge_graph`, open `guide.ipynb`, which is the main tutorial notebook.